**Four misconceptions about fine-grained tool streaming on the Claude API**

Fine-grained tool streaming sends a tool's input to your client as Claude generates it. You enable it per user-defined tool with `eager_input_streaming` set to `true` on a streaming request. These four beliefs about it are wrong.

**"It needs a new event parser."** It uses the `input_json_delta` events of standard tool-use streaming, and the steps for collecting them are identical with or without the field. The one thing to revise is your trust in the output: the server no longer validates fragments, so the string you collect might fail to parse as JSON.

**"Showing fragments live means assembling them myself."** Reacting to a fragment and building the full input are independent jobs. Your code can print each piece on arrival while an SDK accumulator helper, if you use one, puts the complete input together.

**"A tool result has to contain JSON."** The `content` of a `tool_result` carries no such requirement. When you report unparseable input, a one-key wrapper is still worth using:

```json
{
  "INVALID_JSON": "<the unparseable input you received>"
}
```

The wrapper leaves Claude in no doubt that what reached your application was invalid JSON, and it keeps the raw string intact for debugging. Send it serialized to a string, in a `tool_result` block with `is_error` set to `true`.

**"Every broken tool call gets an `INVALID_JSON` reply."** A strict tool call can end with its content block still open and its input cut short. The wrapper pattern does not apply to that call. Your next request to the Claude API leaves it out.